After wiring several tools into a Claude API application, a developer needs to see whether they work together. A prompt that gives a date only as an offset does this for a reminder system, because the date must be computed before the reminder can be created. "Set a reminder for my doctors appointment. Its 177 days after Jan 1st, 2050." makes Claude call `add_duration_to_datetime` and then `set_reminder`. The Claude Academy course "Building with the Claude API" uses that sentence as its test of multiple tool usage.